# Worked example: a long test run in VS Code with Claude Code 2.1.287

Priya used the Claude Code extension for VS Code after updating to version 2.1.287, which was released on October 1, 2026.

**Step 1: clearing the foreground.** Claude started her project's test suite, which was slow. Priya chose "Run in background" on the running command. That option was new in this release for VS Code and applied to running sub-agents as well as commands. The tests moved to the background and she kept working.

**Step 2: checking progress.** She opened the agent map in VS Code. The same release began showing the output of background shells and Monitors on their cards there, so she read the test output on the shell's card.

**Step 3: using the browser.** Priya had the Claude in Chrome "Enabled by default" switch on. As of 2.1.287, that switch also connected the editor's own sessions, so her VS Code session was connected. When Claude needed to act in the browser, the session still asked her first.

**Step 4: a model switch.** Later, one of her messages was flagged and Claude Code switched models automatically. Her current effort level stayed as it was. Version 2.1.287 had changed automatic switches after a flagged message to keep the current effort level rather than adopt the new model's default.